**The iubenda plugin for Claude: what it is and what it produces**

The Claude marketplace lists a plugin titled "iubenda: Privacy policy & cookie banner." Its listing presents it as a tool for GDPR and CCPA compliance, with three areas named in its summary: cookie consent, a cookie scanner, and terms and conditions. The user handles a website's privacy compliance by asking Claude.

Three documents can be generated for a website or an app: a privacy policy, a cookie policy, and terms and conditions. After that, the user can set up a cookie banner, which collects cookie consent from the site's visitors.

According to the listing, iubenda's privacy policy generator builds the policy from the services that the site actually uses. Those services reach the policy in one of two ways. The user can add them from iubenda's catalog, which holds thousands of services. The user can also run the cookie scanner, which finds the trackers and third-party services on the live site, and then add its findings to the policy.

The listing names its intended audience as founders, agencies and developers who need to meet legal requirements on privacy. It cites the General Data Protection Regulation (GDPR), the EU ePrivacy Directive, and the California Consumer Privacy Act (CCPA) along with other US state privacy laws. It also refers more broadly to privacy rules across markets.